`inference.gateway.streaming` is the setting that turns off streaming in self-hosted Claude Managed Agents, and changing it is the last of three steps:

1. Raise the read timeouts of the model gateway and its proxies to match `limits.model_call_timeout` (20 minutes by default).
2. If another provider is in use, remove the settings that `gateway` doesn't accept, such as `inference.model_fallback`, and then switch to the `gateway` provider.
3. Set `inference.gateway.streaming` to `false` and apply the change.